**New here. The Claude API call for listing a workspace's service account members wants an "org:admin" token. Where do I get one?**

There are two sources for it. The first is the `ant` login command with the scope named explicitly:

```bash
ant auth login --scope org:admin
```

The second is a workload identity federation rule, often shortened to WIF. Either route gives the OAuth access token with the `org:admin` scope that the beta endpoint `GET /v1/organizations/workspaces/{workspace_id}/service_accounts` (List Service Account Workspace Members) requires. An Admin API key cannot stand in for that token, since this endpoint does not accept Admin API keys.